To give a Claude Managed Agents agent the built-in toolset minus one tool, list that tool in the toolset's `configs` with `enabled = false`. Here web fetch is the tool switched off, and the model and system prompt sit in the same block:

```hcl
resource "anthropic_beta_agent" "assistant" {
  name = "quickstart-assistant"

  model = {
    id = "claude-opus-5-6"
  }

  system = "You are a concise, careful assistant."

  tools = [
    {
      agent_toolset_20260401 = {
        configs = [
          { web_fetch = { enabled = false } },
        ]
      }
    },
  ]
}
```

Web search is disabled the same way, with `{ web_search = { enabled = false } }`. The toolset key is `agent_toolset_20260401`, and the block is the beta Anthropic Terraform provider's `anthropic_beta_agent`.